The Usage and Cost Analytics API and the Claude Enterprise Analytics API both changed on December 22, 2026 for Claude Enterprise cost and usage reports. Their `model`, `product`, and `context_window` fields became able to hold `null`. The change covers data from November 1, 2026 (UTC), which is earlier than the announcement, and integrations have to be updated to accept these null values.